# Annotated log: three memory failures from a Go sandbox worker

Claude Managed Agents (beta) can run tools in a self-hosted environment, where an SDK environment worker on your infrastructure claims work items and downloads each attached memory store to `/mnt/memory/<store-name>/`. When a mount or a background sync fails, the session's events say nothing about it. The worker's log holds the only record. Below are messages a Go worker might write, each with its reading.

```text
the work item carried no sessions token
```

Go exposes this as `ErrSessionMemoryNoToken`, and the work item fails. The per-session `secret` never reached the worker, either because the organization doesn't have memory on self-hosted enabled or because the script that spawned the sandbox dropped it. Pass `ANTHROPIC_WORK_SECRET` through to the sandbox. A worker that polls and runs in one process has no spawn step, so if it still prints this line, contact support.

```text
something already exists at the memory store's path
```

An earlier worker was killed and its directory survived. Delete the directory that the message names. Edits in it that had not yet synced are lost.

```text
cannot create the memory store's folder
the worker host must make this mount path writable
```

These two arrive together and point to permissions: the account running the worker can't create directories under `/mnt/memory`. Give it ownership:

```bash
mkdir -p /mnt/memory && chown <worker-user> /mnt/memory
```

The last two errors both concern the mount path but call for opposite actions. One means removing something that is in the way, and the other means granting the worker the right to create a directory.